The bottom of a slide and the top of a report each have a fixed layout in the sample brand rules of Acme Corporation, a made-up company. Slides end with this footer:

```
© 2025 Acme Corporation | Confidential | Page [X]
```

Reports use this header:

```
[Logo]     [Document Title]     Page [X] of [Y]
```

A third layout, for email signatures, lists name, title, company with tagline, phone, email and website. All three placeholder templates come from REFERENCE.md in the applying-brand-guidelines skill in Anthropic's claude-cookbooks GitHub repository.